**`advisory`: the first home for a new classifier**

`advisory` is a list on a Claude Approvals rule. A classifier listed there runs on pull requests and is billed, but it decides nothing about approval. Use it to introduce a custom classifier: in the root `.claude/approvals.yml`, choose a rule that has a `verdict` and whose `paths` match the files you want judged, and add the classifier's name under `advisory`. Make a rule depend on the classifier only after you trust its answers. Claude Approvals is in public beta for organizations on Team and Enterprise plans.